An observability engineer collects telemetry from Claude Code, Anthropic's agentic coding tool, across dozens of build machines. Looking at the data, she can't tell which machine a given record came from, and she wants the machine's name and identifier attached.

Claude Code 2.1.326 added `OTEL_RESOURCE_INCLUDE_HOST` for this. Turning it on includes two values in the OpenTelemetry resource attributes:

- `host.name`
- `host.id`

It is off by default, so upgrading to 2.1.326 does not by itself add host information to the resource attributes. The engineer has to turn `OTEL_RESOURCE_INCLUDE_HOST` on for the machines where she wants `host.name` and `host.id` included. Teams that leave it alone keep the default, in which the setting does not add those two attributes.